Trends over 14 and 30 days, built from the days already stored, sit next to today's figures on one page per site that Anthropic's Claude for Manufacturing plugin refreshes on each morning-pulse run of `daily-production-report`. That page, held in the user's Claude artifact store, is the Operations Command Center. Open corrective actions get their own page, led by customer notification clocks and maintained by the nonconformance and 8D skills: the Quality Register. Each remains private until the user shares it, and no run claims "updated" unless the publish really came back.